**Q: My understanding is that "per-protocol" in the clinical-trial-protocol skill just means anyone who took the drug at least once. Correct?**

No, the bar is higher than a single dose. In Anthropic's clinical-trial-protocol skill (anthropics/life-sciences), the Per-Protocol (PP) population is the participants who completed the study per protocol without major deviations. To be included, a participant must have received at least a set percentage of planned intervention doses (for example ≥80%), completed all required efficacy assessments, and had no major protocol deviations affecting efficacy. The protocol has to specify what counts as a major deviation.

PP is used for supportive efficacy analysis, where it estimates the treatment effect under ideal adherence. The one-dose threshold belongs to the skill's Modified Intent-to-Treat and Safety populations.